Usage with `null` in both `account_id` and `api_key_id` is what the legacy Usage and Cost API's usage report shows for some Claude Managed Agents (beta) sessions. It happens when a deployment started the session, or when a workspace key did. Such usage is attributed to a service account that Anthropic manages, with an ID of the form `svac_...`. To see that account, group the report by `service_account_id`.